**I assumed Apollo's pre-built templates were static text and only the from-scratch emails used AI. Is that so?**

No. According to Anthropic's customer story about Apollo, all of the sales engagement platform's pre-built sales messaging templates use Claude for dynamic content generation. That covers templates such as a cold outreach template and a re-engagement sequence. Apollo's aim in using Claude here is for each message to feel personalized rather than templated. The templates are one of several Claude-powered components at Apollo, alongside the AI Copywriter model, signal aggregation, and voice and tone matching.